**`toolsFence` and the tool-call trace**

`toolsFence` in `src/brief.ts` belongs to the tool-call trace of the Chat SDK × Claude Managed Agents quickstart (anthropics/claude-quickstarts). The bridge collects each `agent.tool_use` (name plus input hint, failures marked from `agent.tool_result`) and posts the list as a fenced ```` ```tools ```` message when the turn ends cleanly. The trace is never stored; `/api/history` re-derives it from the event log, so reloads keep it. The page shows a collapsed, expandable list in plain text only, since tool inputs can quote pages the agent read. Non-web adapters display the raw fence unless it is filtered out or re-rendered per surface.